Before hunting for a cheaper model or effort level, a team building on the Claude API needs to know what its tokens are being spent on, and it should have caching handled already. One command in Claude Code covers both needs. It profiles token use, then works through the cost levers in sequence, starting from caching. That command is `cost-optimize`, part of the Claude API skill, and it is meant to precede the search for other savings:

```text
/claude-api cost-optimize
```